A freelance web developer, Hana, suspects that an add-on she installed in Claude Code is rewriting whitespace in a client's stylesheets. To test the theory she usually removes the add-on completely and installs it again afterward, which is a lot of work for a ten-minute check.

The Claude Code shell command `claude plugin disable [plugin] [options]` is made for this: it turns a plugin off without uninstalling it. From her shell, outside a session, she runs:

```bash
claude plugin disable formatter
```

The result is `Successfully disabled plugin: formatter (scope: project)`, naming the scope, or settings file, that the command auto-detected. In a terminal the word `Successfully` is left out of that line. When the test is done, `claude plugin enable formatter` turns the plugin on again. Disabling fails if another enabled plugin depends on this one or her organization requires it as a synced plugin.